**I normally build Boolean search strings. My understanding is that the OpenAlex connector for Claude handles those and also does meaning-based search. True?**

That's right. The OpenAlex connector, which links Claude to the OpenAlex index of scholarly research, supports both styles. You can search by keyword with Boolean operators, as you already do. You can also use semantic search: describe what you're looking for in a sentence, and it finds papers that match the meaning of that description. Beyond those two search modes, the connector follows citation links in both directions from a given paper. It can trace who cites the paper, and it can show what the paper builds on.